When Claude cannot tell which of Zapier's discovery surfaces (MCP, SDK or app directory) to use for a product, Anthropic's Small Business plugin points it to two machine-readable indexes published by Zapier. They do not search for an app. Their use is to show where a search should be made. The build-connector skill's discovery file names the two as `zapier.com/llms.txt` and `zapier.com/.well-known/ai-catalog.json`.